Sofia, the best proposal writer at an events agency, has handed in her notice. Half the account managers rely on a pitch-deck workflow she built in Claude, and their team lead, Omar, is planning to copy its files somewhere before her last day so it doesn't vanish with her.

He can first check how it reached them. Sofia published the skill to the organization library with "Publish to org," and in a Claude Team or Enterprise organization, published skills and plugins are managed by the organization. When the author leaves, the published item stays in the library.

An Owner can confirm it is there on the "Inventory" tab of Organization settings > Plugins & skills, which lists every approved item. The row's menu also lets the Owner view its files and change how it is offered.